**Q: I keep writing "please reply in JSON" in my prompts to Claude. Does the API have a real feature for controlling the shape of the response?**

It does, and the feature is called structured outputs. You send a JSON schema (a description of the fields and types you want) along with your Claude API request, and Claude's response follows that schema. The shape of the answer comes from the schema attached to the request, so you define it as data your application owns. As an example, a schema for customer feedback could declare a category string, a numeric confidence score, a list of tags and a sentiment string, and the response would be JSON matching those fields. Structured outputs is a stable feature on the Claude API.